**`server.resources.limits.memory` in the Managed Agents Helm chart**

On Kubernetes, the Helm chart value `server.resources.limits.memory` sets the memory limit of a self-hosted Claude Managed Agents server, and its default is 6 GiB. The server's event read limit, the most bytes of one thread's events that it reads into memory, depends on that memory limit by default. Raising the chart value therefore raises the read limit. If the deployment sets `server.goMemLimit`, raise that value too. Then apply the change with `helm upgrade` from the installed release's archive and restart the servers.